**Updating an allowlist of variables after an upgrade**

A university's research computing administrator, Priya, keeps a fixed list of variables that her launch script hands to Claude Code. After moving her machines to v2.1.339, she wonders which address settings belong on that list.

She operates a Claude Code self-hosted environment (public beta, Team and Enterprise plans), where her wrapper script runs in place of the Claude Code binary and starts it as a child. Because the wrapper rebuilds the child's environment, these address variables must come along:

- `SESSION_INGRESS_URL` and `CLAUDE_RUNNER_API_BASE_URL` hold the Anthropic API address for session-scoped calls. Both have to be carried over. Wrappers receive `CLAUDE_RUNNER_API_BASE_URL` from runners on v2.1.339 or later.
- `CLAUDE_CODE_RUNNER_FORWARDER_ORIGIN`, when set, is the address of the runner's proxy-authorization listener. It requires v2.1.339 or later on the runner and the child.

The third one can be unset, so under `set -u` Priya expands it as `"${CLAUDE_CODE_RUNNER_FORWARDER_ORIGIN:-}"`.